A site reliability engineer at a game studio is puzzled. A developer walked away from a session, it timed out for being idle, and the dashboard filed it under successes. He suspects a bug.

The count is correct. In Claude Code self-hosted environments (public beta, Team and Enterprise plans), the runner is the process that executes cloud sessions on your hosts, and its `sessions_completed_total` counter means "ended cleanly", which is broader than "the work finished". It increments in these cases:

- The session's child process exits on its own with code `0`.
- The session is archived or deleted while the child is still connected.
- The runner releases the session at the idle timeout, the retire time or the `--kill-session-after-min` limit.
- A startup timeout occurs.
- The poll loop notices a server-side deassign before the child has exited.

The last three are clean handbacks of the slot, and his idle session belongs among them.